A Python tutoring app calls Claude from dozens of places through the standard `Anthropic()` client. Facing a move to the company's Google Cloud project, the developer sketches an adapter layer to translate every call into some new method style.

No adapter is needed on Claude Models on Google Cloud (Anthropic managed), the Anthropic-operated Claude API reached with Google credentials. Once constructed, the platform's client is called the way `Anthropic()` is called. Only the construction differs:

```python
from anthropic import AnthropicGoogleCloud

client = AnthropicGoogleCloud()
```

From there, the app uses `client.messages.create(...)`, `client.beta.sessions.*` and the other familiar method paths. One condition applies: the platform has per-feature limits, so the developer should confirm the availability of each feature that the app uses. The client is in beta, and the newest major SDK versions send API version `2026-10-21`, which rejects some requests that older code sends.